One gym-class booking company gets workload identities from two places: GKE for its chat service, and a SPIRE OIDC discovery provider that it operates itself for batch jobs. Both sign in to the Claude API, and the platform lead asks which one needs attention when signing keys change.

The self-run issuer does. Workload Identity Federation (WIF) verifies tokens against the issuer's public key set (JWKS), which Anthropic caches in `discovery` and `explicit_url` modes. A key used immediately after publication might cause signature errors for up to 1 minute. Managed identity providers typically publish new keys early on their own.

Whoever operates an issuer should confirm that its rotation policy publishes new keys ahead of first use, by at least 15 minutes. Besides SPIRE, this applies to a self-managed Kubernetes cluster or an Okta custom authorization server with a configured rotation schedule.